**We have several workspaces with different data retention setups. How do I tell which of them are eligible for our own encryption key?**

Check each workspace against two conditions. On Claude Platform, a customer-managed encryption key (CMEK) can be attached only if the workspace meets at least one:

- It has **Standard data retention**, which is 30 days.
- It uses Enterprise Frontier Safeguards (beta).

A workspace that satisfies neither can't take a key. This rule is how CMEK interacts with zero data retention (ZDR), so look most carefully at any workspace you run under ZDR. Keep in mind, too, that Enterprise Frontier Safeguards is a beta feature if you plan to qualify through the second route.